Hannah, a freelance web developer, updated Claude Code, signed in again with her Claude account, and noticed that the sign-in asked for something she didn't remember granting before: access to her claude.ai plugins. She wondered whether something had gone wrong. The request matched a deliberate change. Claude Code 2.1.273, released on September 15, 2026, changed sign-in with a Claude account so that it also requested access to the user's claude.ai plugins. The change concerned sign-in with a Claude account specifically. Hannah could confirm which release she was on by running `claude --version` in her terminal.